Two teams at a logistics firm keep reporting different customer counts because one means paying companies and the other means individual logins. The operations analyst who has to reconcile them can record the difference in the Entity Clarification part of the domain template, which belongs to the data-context-extractor skill in Anthropic's Data Analyst plugin. That part takes an ambiguous business term and lists every meaning with its definition, table and ID field:

```markdown
**"[AMBIGUOUS_TERM]" can mean:**
- **[MEANING_1]**: [DEFINITION] ([TABLE]: [ID_FIELD])
- **[MEANING_2]**: [DEFINITION] ([TABLE]: [ID_FIELD])

Always clarify which one before querying.
```

The analyst enters the disputed word, gives each meaning its own line, and ties it to the table and ID field that hold it. The closing instruction stays in the file: the intended meaning is always to be clarified before a query is written.